A 6:00 am email listing the day's biggest priorities goes out every morning at one Tulsa, Oklahoma, company, according to its owner. By his account, Claude produces it by going through the CRM, collecting the to-do items and ranking them. The company's name for it is the daily briefing. The business is Driller Design Co., and owner Garrett French shared the routine on the first leg of Anthropic's Claude SMB Tour.